Only one piece of a schema-constrained request on Claude Platform is cached: the JSON schema, which is kept for up to 24 hours counted from when it was last used. Neither the prompts nor Claude's outputs are stored. These are the terms of the qualified zero data retention (ZDR) eligibility of structured outputs, with restrictions applying to Covered Models. Strict tool use, set with `strict: true` on tools, falls under them too because it shares the grammar pipeline.